**Q: I've built eval harnesses before and I'm curious about the internals. What does skill-creator's description optimizer do with my test prompts once it starts?**

The script is `scripts.run_loop`, part of the skill-creator skill in Anthropic's claude-plugins-official repository. It first splits the eval set, your prompts labeled as should-trigger or should-not-trigger, into 60% train and 40% held-out test. It evaluates the skill's current description by running each query 3 times to get a reliable trigger rate. Next it calls Claude to propose improved descriptions based on what failed. Every new description is re-evaluated on both the train and test portions, and the cycle repeats for up to 5 iterations.